# The four warranties in the Anthropic Software Directory Terms

The Anthropic Software Directory Terms govern anyone who submits an MCP server, Skill folder, plugin, app, or other software, container, or data for inclusion in an Anthropic directory, repository, surface, or similar offering. The terms call the submitted item "Software" and the places where it can be listed "Directories." Their prior version was titled the Anthropic MCP Directory Terms and Conditions.

The act of submitting carries four statements that the submitter represents and warrants to Anthropic.

**Rights.** The submitter has all the rights necessary to provide the Software to users and to grant the rights set out in the terms. This warranty also looks forward, because the submitter promises to maintain those rights.

**Lawful and policy-compliant use.** Both the Software and its ordinary, intended use comply with all applicable laws and regulations, and neither violates Anthropic's Software Directory Policy. That policy is a separate document, currently at https://support.claude.com/en/articles/13145358-anthropic-software-directory-policy, and it may be updated from time to time.

**Accurate information.** Any information that the submitter gives Anthropic will be accurate and up-to-date.

**Privacy disclosures.** The fourth warranty is conditional. It applies if the submitter or the Software collects or shares user information or other personal data. In that case the submitter provides a privacy policy for the Software, adheres to it, and also provides all applicable third-party privacy policies. Every one of these policies must tell users clearly and accurately what user information the submitter and third parties collect, and how the submitter and third parties use and share it.